To let a user choose several libraries at once, a Claude Code slash command can call the AskUserQuestion tool, which shows a question with options, and enable multiple selection. One published example, whose frontmatter reads `allowed-tools: AskUserQuestion`, asks "Which libraries does your project need?" with `multiSelect: true` and then handles each pick:

```markdown
For each selected library:
- Add to package.json dependencies
- Generate sample configuration
- Create usage examples
- Update documentation
```

Any combination of libraries is a valid answer. This example is Pattern 5, Dependency Selection, from `interactive-commands.md`, a reference file in the command-development skill of the plugin-dev plugin in anthropics/claude-plugins-official.